`policy_ref` is the key that ties each rule to a numbered policy clause in the Claude Cookbook guide "Content policy enforcement with Claude". The Python notebook collects these values into two sets, one for the hand-written golden ruleset and one for the ruleset Claude compiled. `g_refs - c_refs` gives missing clauses and `c_refs - g_refs` gives extra ones. In the guide's run both differences were empty. The notebook then makes the golden ruleset active so results are reproducible run to run, and `compiled` can be swapped in.

```python
g_refs = {r["policy_ref"] for r in golden["rules"]}
c_refs = {r.get("policy_ref") for r in compiled["rules"]}
active = golden
```